**Token figures for a subagent cover one request**

A subagent can make several API requests before it finishes, but the token numbers in its TypeScript Agent SDK result describe only the last of them. Treating those numbers as the cost of the entire run would be a mistake, since Claude Code takes them from the final request alone. The service tier in the result is likewise whatever string the API reported for that closing request, found at `usage.service_tier`. The fields with this scope are `usage` and `totalTokens` on an `AgentOutput` whose `status` is `"completed"`.